State-changing commands, such as restarts, deletes and config edits, can be placed behind an evidence check in a prompt for Claude Fable 5. The model must confirm that its evidence justifies the particular action before running it:

```text
Before running a command that changes system state (restarts, deletes, config edits), check that the evidence actually supports that specific action. A signal that pattern-matches to a known failure may have a different cause.
```

These two sentences close a longer prompt that sets boundaries on unrequested actions.